After a developer commits a patch for a reported vulnerability, the finding can close without anyone updating its status. The change to the affected code prompts Claude to examine the finding again, and it becomes fixed only when that check confirms the problem is resolved. Anyone preferring not to wait can set the status to fixed by hand in the UI. This is how Claude Security, in beta on Enterprise plans, tracks fixes.